A school district hides its lesson-pacing plugin from the Substitutes group and preinstalls it for the Science group. One teacher is in both, and the developer wonders which rule she gets and what happens when Science is deleted in a reorganization.

Claude Enterprise installation settings for organization-owned plugins attach to the role-based access control groups managed in User management. When a member belongs to several groups that hold a setting, the most permissive wins, ranked `required`, `auto_install`, `available`, `not_available`. The teacher gets Science's `auto_install` over Substitutes' `not_available`. A member in no group holding a setting gets the organization-wide value.

Deleting a group removes its settings from every plugin. Without Science, this teacher would be left with the Substitutes setting, and the plugin would be hidden from her. The Plugins API shows current settings at `GET /v1/organizations/plugins/{plugin_id}/installation_settings`.